A game studio's matchmaking service is eating memory, and its chat service keeps going down and coming back. Jonas, the developer assigned to both, wants to know what to inspect first.

The example Kubernetes Operations skill, part of the enterprise-devops sample in plugin-dev's advanced plugin example in anthropics/claude-plugins-official, lists both among its common issues. High memory usage starts with this check:

```bash
kubectl top pods
```

Jonas looks for pods near their memory limit. The fix is to increase limits or optimize the application.

Frequent restarts call for two commands:

```bash
kubectl get pods
kubectl logs <name>
```

The signs to look for are liveness probe failures (the liveness check restarts unhealthy pods) or OOMKilled. The skill's fix is to adjust health checks or increase memory.